**How to close the patch gap, following Anthropic's first recommendation**

"Close your patch gap" is the first recommendation in Anthropic's post "Preparing your security program for AI-accelerated offense." Anthropic's reasoning is that AI models are very effective at recognizing the signatures of known, already-patched vulnerabilities in systems that remain unpatched. Reversing a patch into a working exploit is mechanical analysis of the kind these models excel at, so the window between a patch's publication and an exploit's availability is shrinking. Anthropic recommends four actions.

1. **Clear the KEV catalog.** The CISA Known Exploited Vulnerabilities (KEV) catalog holds vulnerabilities confirmed to be under active exploitation. Patch everything on it immediately, and treat any entry that is reachable from a network as an emergency.
2. **Rank the remainder with EPSS.** The Exploit Prediction Scoring System (EPSS) gives a daily-updated probability that a Common Vulnerability and Exposure (CVE) will be exploited in the next 30 days. Choose a threshold and, once the KEV list is done, patch everything above it. This order helps reduce thousands of open CVEs to a manageable queue.
3. **Shorten time-to-patch on internet-exposed systems.** Patch internet-facing applications within 24 hours of an exploit becoming available, and patch other vulnerabilities within days.
4. **Automate deployment and reboots.** Do this where the risk of an automated update causing an outage is acceptable. In Anthropic's words, "Manual approval steps add delay, and delay is now the primary risk."

For the last step, Anthropic notes that most cloud and OS vendors already ship patch automation, and that turning it on is often a simple configuration change.